**Q: The SDK handles headers for me, so I never need to think about any of them, right? We just switched to an organization-scoped Developer API key.**

There is one exception, and your new key triggers it. Anthropic's client SDKs send the authentication, version and content-type headers to the Claude API for you, but with a Developer API key scoped to the organization you must pass `anthropic-workspace-id` yourself.

The header holds the ID of the workspace that the request runs in, for example:

```
anthropic-workspace-id: wrkspc_01AbCdEfGhJkLmNpQrStUvWx
```

It is required with that kind of key on direct HTTP requests as well.